An Anthropic SDK client that receives a customer's OAuth access token at construction, as its authentication token, sends only that token. This holds even when `ANTHROPIC_API_KEY` is set in the process. The token comes from Linked billing, a feature of the Claude Platform OAuth beta in which each linked customer has a credential that can bill only that customer. A client that reads the token from `ANTHROPIC_AUTH_TOKEN` behaves differently and sends the API key in its place.